**AI Fluency**

AI Fluency is the ability to collaborate effectively with AI tools such as Claude. It goes beyond knowing which buttons to click, and it includes developing the judgment to use AI well across different situations. Anthropic's free AI Fluency course explores its four core competencies (Delegation, Description, Discernment and Diligence) in depth, with practical exercises and real-world applications.